**A ticket was filed and nobody asked first**

Siobhan, a product manager, starts Claude Code cloud sessions to triage bugs. She connected her team's task tracker and marked the tool that creates tickets as **Needs approval**. This morning she found a new ticket that Claude had filed without checking with her.

The session was running in auto mode, the Claude Code permission mode in which a classifier model reviews actions instead of the user. In auto mode, Claude can use a connector tool without asking, even when that tool is set to **Needs approval**.

To have Claude ask first in the cloud sessions she starts, Siobhan opens her connector settings at https://claude.ai/customize/connectors and sets the ticket-creation tool to **Always ask**, if that option is available. The stated effect of **Always ask** applies to cloud sessions that she starts herself.